An IT administrator has just heard that the organization's Primary Owner applied the HIPAA configuration, and wants proof that it reached the laptops where staff run Cowork. The confirmation happens in Claude Desktop, on one managed macOS or Windows computer, after the configuration is applied. It covers Cowork (local mode), meaning Cowork sessions in Claude Desktop that run on the computer instead of in the cloud. There are four steps:

1. Ask an Owner to make sure Cowork is still on, because applying the configuration can turn it off.
2. Quit Claude Desktop and open it again.
3. Look for the **HIPAA configured** label in the account menu.
4. If the organization uses Cowork monitoring, run a task and confirm that the events the collector receives contain no prompt text, model responses, or tool inputs.

The label looks the same under the unified and earlier configurations.